# Trading immediate answers for lower price and higher throughput

Sending Claude one request and waiting for its reply gives an instant result at the standard price. When the replies can wait, submitting the requests as a group for asynchronous processing reduces the cost by 50 percent and raises throughput. On Claude Platform, that grouped, asynchronous route for Messages requests is the Message Batches API.